An admin screen for a garden-planning service needs a dropdown that runs from "quick and cheap" to "as capable as possible." Its developer was about to invent a 1-to-10 scale and translate each number into prompt wording.

Claude's effort parameter already provides that range, in five named levels. Ordered from most token-efficient to most capable, they are `low`, `medium`, `high`, `xhigh` and `max`. Going up spends more tokens for more capability. Going down gives faster, cheaper responses and gives up some capability. In the Messages API, the chosen level goes in `output_config.effort`.

The dropdown needs two safeguards. The `xhigh` and `max` levels are available on most models that support effort, but not all, so the options should depend on the selected model. And when the recommended levels for a specific model differ from the general level descriptions, the model-specific recommendations win.